**Is the fetched page just a string inside the web fetch result?**

*I assumed a successful web fetch in Claude's beta Messages API would be a URL plus a plain string of page text, so I typed `content` as a string. Is that right?*

No. In the beta Messages API, the success content of a `web_fetch_tool_result` block is an object with `type: "web_fetch_result"`, and its own `content` field is a document block (`BetaRequestDocumentBlock`), not a bare string. Next to it are `url`, a required string holding the fetched content URL, and `retrieved_at`, an ISO 8601 timestamp of when the content was retrieved. `retrieved_at` is optional and may be null, so your types should allow for its absence. Note the nesting: the outer block's `content` is the `web_fetch_result`, and that object's `content` is the document.